**Q: I turned on OpenShell's JSON audit export with the docker driver and can't find a log file. Has anyone else hit this?**

The openshell-policy reference project in anthropics/claude-quickstarts reported the same thing on NVIDIA OpenShell 0.1.2 under the docker compute driver. It enabled the export of OCSF events (OpenShell's audit records) as JSON globally:

```
openshell settings set --global --key ocsf_json_enabled --value true
```

It then created a sandbox and made a network request from it. The supervisor logged `OCSF JSONL logging toggled`, yet no `/var/log/openshell-ocsf.*.log` existed in either the supervisor container or the workload container, and no error was logged. The project lists the impact as having no structured audit trail.